# The Zoom Plugin's Environment Variables Hub and Its OAuth Keys

The Zoom plugin is a Claude plugin for planning, building and debugging Zoom integrations. It lives in the `partner-built` folder of the anthropics/knowledge-work-plugins repository on GitHub. Inside its general skill, at `skills/general/references/environment-variables.md`, sits a reference file titled "Cross-Product Environment Variables (Hub)". The file describes itself as a normalization map: it lists the `.env` keys (named configuration values kept in an environment file) that are common across Zoom products, the products that typically use each key, and the place where each value is found. Product-specific details are maintained separately, in a `references/environment-variables.md` file belonging to each product skill.

Four of the hub's keys concern OAuth. The most widely shared pair is `ZOOM_CLIENT_ID` and `ZOOM_CLIENT_SECRET`. The hub lists their typical products as OAuth, the REST API, Team Chat, WebSockets, RTMS when it runs in OAuth mode, and the Contact Center APIs. Both values come from one place, Zoom Marketplace -> your app -> App Credentials.

Two further keys are each tied to one kind of OAuth app. `ZOOM_ACCOUNT_ID` is listed for Server-to-Server OAuth flows, and a developer finds it in Zoom Marketplace among the Server-to-Server OAuth app credentials. `ZOOM_REDIRECT_URI` is listed for user-level OAuth apps, and its location in Zoom Marketplace is the OAuth redirect/allow list.

A reader who needs more than the name and location of an OAuth key follows the hub's link to the OAuth skill's own reference, `../../oauth/references/environment-variables.md`.